Claude can help a Scale-stage startup put its accumulated user data to work in three ways, according to Anthropic's Founder's Playbook. It can audit whatever user interaction data the company has collected, identify the highest-signal behavioral patterns within that data, and design the feedback loop that turns ongoing usage into systematic model improvement. The playbook presents this as part of compounding user data into a defensible advantage.